**Q: Any examples of slash commands written for plugins specifically, say ones that use scripts or integrate agents?**

The command-development skill in the plugin-dev toolkit for Claude Code collects those in plugin-commands.md, an example file with 10 plugin-specific command examples. On the scripting side, it includes simple plugin commands with scripts as well as multi-script workflows. Agent and skill integration is represented, as are multi-component workflows. The remaining categories are template-based generation, configuration-driven deployment, validated input commands and environment-aware commands. The skill is published in the anthropics/claude-plugins-official GitHub repository, where its other example file, simple-commands.md, covers commands for tasks such as code review and testing.